A finance analyst at a logistics startup keeps a spreadsheet of per-model token prices. Each week he multiplies token counts by those rates to estimate what the company's agent spent asking a more capable model for guidance, and he has to keep the rates current by hand.

Claude Managed Agents makes that rate card unnecessary for advisor consultations. An advisor is a more capable model that the working model can consult mid-turn, available under the `managed-agents-2026-04-01` beta header. Each consultation is a thread, and the thread's `usage` holds `input_tokens`, `output_tokens` and `list_cost`. The `list_cost` value is the thread's tokens priced at the advisor model's public list price, so the figure comes from the API. Its amount is an integer string in minor units of USD. With a retrieved advisor `thread` in the Python SDK:

```python
usage = thread.usage
print(usage.input_tokens, usage.output_tokens, usage.list_cost.amount)
```